**Pairing session: planning a refactoring agent on Claude Platform**

Two engineers are sketching an agent that will refactor a repository over many turns through the Messages API.

**Ines:** It has to change source files and then prove nothing broke. Is that one tool?

**Dmitri:** Two that go well together. Claude makes the change with the text editor tool, which views and modifies text files. Then it uses the bash tool, `bash_20250124`, to request the command that runs the code. Our application executes that command in a shell we own.

**Ines:** Which commands should we expect?

**Dmitri:** Ordinary development ones. `pytest && coverage report` for the Python tests, `npm install && npm run build` for the front end, and `git status && git add . && git commit -m "message"` to record progress.

**Ines:** Why commit in the middle of a run?

**Dmitri:** For long-running agent work, Git can serve as the checkpoint-and-recovery mechanism.

**Ines:** We already have the code execution tool switched on. Can the tests run there?

**Dmitri:** That tool runs in Anthropic's sandboxed container, which is a different environment from our local bash session. The two share no state, so whatever `npm install` put in our session isn't in the container. If we keep both tools, the prompt has to help Claude distinguish one environment from the other.

**Ines:** We may move from the Claude API to Microsoft Foundry. Do we lose bash?

**Dmitri:** No. It works with every model over the Messages API on both. It's also on Amazon Bedrock, Amazon Bedrock (bedrock-runtime), Claude Platform on AWS, and Claude Models on Google Cloud in the Anthropic managed and Google managed forms.